`generated.tf`, the file that `terraform plan -generate-config-out=generated.tf` produces during an Anthropic Terraform provider import, needs hand edits in three areas:

- Secrets can't be imported. Supply them in the write-only arguments, whose names end in `_wo`, of vault credentials and of a deployment's GitHub repository.
- Skill files can't be imported either. Put them in each skill's `file` blocks.
- URLs are sensitive and come out as `null`. Set them in each agent's `mcp_servers`, and in `mcp_server_url` and `token_endpoint` on vault credentials.